**I'm new to this. People keep saying Claude Desktop on 3P can sign in through "the broker." What is that, concretely?**

It's the Microsoft sign-in component that belongs to the operating system, and the component differs by platform. On Windows it is Web Account Manager, usually shortened to WAM, which comes with Windows 10 and later. A Mac gets it from two pieces working together: the Intune Company Portal app and the Microsoft Enterprise SSO plug-in. Claude Desktop on 3P can run its Microsoft Entra ID sign-in through that component in place of a browser or a device code. Brokered sign-in exists on Windows and macOS only.